Knitters use a pattern resizing helper in two ways: a few quick adjustments, or a marathon redesign of a whole sweater. For the first, the developer cares about low input costs. For the second, she needs room in the context window, and she had planned to ask for zero retained turns of Claude's past reasoning.

The setting is `keep` on thinking block clearing (`clear_thinking_20251015`), a context editing strategy on the Claude API (beta header `context-management-2025-06-27`). It accepts two forms. `{"type": "thinking_turns", "value": N}` keeps thinking blocks from the last N assistant turns, and N must be greater than 0, so zero is not an option. `"all"` keeps every thinking block and maximizes prompt cache hits. The choice depends on whether cache performance or context window availability matters more:

```python
quick_session = {"type": "clear_thinking_20251015", "keep": "all"}
long_session = {
    "type": "clear_thinking_20251015",
    "keep": {"type": "thinking_turns", "value": 1},
}
```

Either dictionary goes in the `edits` array of `context_management`.